**Is there a Claude plugin for working with Tray workflows by just describing what I want? Our workspace is in the US, if that matters.**

Yes, and the region does matter. Tray iPaaS is a plugin listed in the Claude marketplace at claude.com/marketplace/plugins/tray-ipaas. Its listing says that it lets you build, run, and validate Tray workflows in natural language, so all three of those steps can start from a plain description of what you need. The listing also states that the plugin is "For Tray workspaces in the US region." Since your workspace is in the US region, it falls within the scope that the Tray iPaaS listing names.